A bookstore chain imagines a recursive inventory audit: a helper per store, and any helper facing a huge stockroom launches its own background job with a helper per shelf.

Dynamic workflows in Claude Managed Agents (beta on every model, header `managed-agents-2026-04-01`) cover the fan-out but not the recursion. A workflow is a program that an agent writes to run many agents, and a workflow run is one execution of it, with its agents working in session threads. Starting a run is reserved for the agent on the session's primary thread. An agent inside one of a run's threads can't start a run, so runs never nest.

The audit has to be flattened. The primary agent can write one workflow with a store phase followed by a shelf phase, or it can start separate runs itself, up to 10 open at once by default.